Ama Moyo's team reaches Claude through Amazon Bedrock, while a partner team uses the Claude API directly. Both use auto mode in Claude Code, and she wants to know whether commands get judged by the same standard in each setup.

As of Claude Code 2.1.236, the defaults match. That release improved auto mode on Bedrock, Vertex AI and Foundry so that its classifier uses the same defaults as on the Claude API. Those defaults include severity-scored classification.

The change also applies when telemetry is disabled, so a user who has turned telemetry off gets the Claude API defaults too. For Ama, updating her team to 2.1.236 brings their Bedrock sessions onto the classifier defaults that the partner team has on the Claude API.